**Surely a sandbox like this only has pip and npm? We use Poetry on the backend, Yarn on the frontend, and there's a legacy PHP admin panel.**

All three of your toolchains are covered. A cloud sandbox in Claude Managed Agents (beta) comes with these package managers already installed:

- **Python:** pip, uv and Poetry
- **Node.js:** npm, Yarn, pnpm and Bun
- **Ruby:** Bundler and RubyGems
- **PHP 8.3:** Composer

So the agent can use Poetry, Yarn and Composer immediately, with no step to install them first. For the admin panel, note that the PHP version provided is 8.3. This list describes `cloud` environments, which run on Anthropic-managed infrastructure. A self-hosted sandbox has only what your own worker provides.